**Reading platform settings in TRES**

Platform settings in TRES Finance apply to an individual blockchain or exchange and, optionally, to a single wallet on it. The tres-settings-management skill of the TRES Finance plugin for Claude Code reads them with `platformSettings`, a top-level query in the TRES MCP GraphQL API.

```graphql
query {
  platformSettings(platform: ETHEREUM) {
    results {
      settingsId
      platform
      internalAccountId
      platformSettings {
        commitStrategy
        calculateBalanceDiff
        minLastSyncedAt
        maxToDate
      }
    }
  }
}
```

The query reports explicit overrides only. A platform that runs entirely on defaults is absent from `results`. Every entry that does appear carries a `settingsId`, its `platform`, an `internalAccountId` and a nested `platformSettings` object; the four nested fields shown are a selection, and `introspect("PlatformSettingsObjectType")` lists them all.

Four arguments filter the results. Each is optional and they may be combined. `platform`, of type `Platform`, selects a chain or exchange. `internalAccountId`, an `Int`, selects a wallet. `settingsId`, a `String`, must equal the storage key exactly. `settingsId_Icontains`, also a `String`, matches part of the key, so "ethereum" finds "ethereum_714128".

The first two arguments produce four distinct result sets:

| Arguments given | What comes back |
|---|---|
| None | All stored platform settings |
| `platform` | Platform-wide settings and every per-wallet override on that platform |
| `platform` and `internalAccountId` | The per-wallet override alone |
| `internalAccountId` | All platforms for that wallet |

The example above passes only `platform`, so it returns Ethereum's platform-wide entry along with any wallet-level overrides stored for Ethereum.